**Getting past a Conditional Access block on Claude for Government sign-in**

*Q: Confirmed that a Microsoft Entra ID Conditional Access policy is refusing our Claude for Government sign-ins from Claude Desktop. Who fixes it, and how?*

A: Start with your identity team. Ask them to find the failed sign-in in the identity provider's sign-in logs. From there you have two routes: adjust the policy, or have the user sign in from a browser or device the policy already allows.

If you choose the second route, remember that Claude Desktop opens sign-in in the computer's default browser, so that is the browser the policy has to permit.